To split off a copy of the conversation you are currently having in the Claude Code CLI, you don't need to exit to the shell. You can label the copy as you create it, for example `try-streaming-approach`, or supply no label and let Claude Code take one from the conversation's first prompt. The in-session command for this is `/branch`, typed alone or followed by the name:

```text
/branch try-streaming-approach
```